**My manager asked me to publish our company's server to the official MCP Registry. Who is agreeing to the terms, me or the company?**

The company. When you access or use the official MCP (Model Context Protocol) Registry on behalf of an entity, you accept the Terms of Service for that entity, and each "you" in the terms then means the entity.

There is a condition attached to you personally, though. By acting for the company, you represent and warrant that you have the authority to bind it to those terms. If you are unsure whether you hold that authority, settle the question before you use the Registry on the company's behalf.